**Do I have to join an MCP Interest Group before proposing anything?**

*A colleague told me the path is strict: Interest Group first, then Working Group, then SEP. I have an idea ready now. Am I stuck at step one?*

No, that sequence isn't mandatory. Under SEP-1302, the Model Context Protocol governance proposal created on 2025-08-05 (Final, kept as a historical record), you can start a Working Group (WG, which produces solutions) or a SEP (a proposal) without belonging to an Interest Group (IG, which discusses problems). Input from these groups is welcome but not required. It is still useful: building consensus in an IG is often a good way to justify creating a WG, and a SEP benefits from citing IG or WG support.